The `claude-security --tui` view of the Claude Security plugin is controlled from the keyboard:

- `↑` `↓` or `k` `j` choose a finding or scroll.
- `Enter` reads the chosen finding, after the scan ends.
- `Tab` shows the next panel, and `Shift+Tab` the previous one (Linux only).
- `l` shows the narration, a log of what the scan does.
- `m` shows only the map.
- `?` shows the keys and the map legend.
- `Ctrl+L` draws the screen again.
- `Ctrl+Z` goes to the shell on Linux only, and the scan can pause until `fg` is typed.